**Scores of 100, 99, 98 after reranking**

Three documents reranked by Claude receive the scores 100, 99 and 98 in the Claude Cookbook guide on retrieval augmented generation (July 2, 2024). The numbers are computed from rank position alone: counting starts at 100 for first place and descends by 1 per step. A loop over `enumerate(reranked_results)` supplies the position `i` for this Python assignment:

```python
result["relevance_score"] = 100 - i
```

The value is stored under the key `relevance_score`, and the function that writes it is `rerank_results`.